Game masters describe a character in prose, and a tabletop role-playing tool builds a JSON sheet from it. The `stats` field was declared as an object with no keys, in the hope that suitable ones would appear. It returns as `{}`.

When a field comes back as an empty object under structured outputs on the Claude API, with a supported model such as `claude-sonnet-5-6`, the fix is to list that object's keys in the schema. This game has fixed stats, so the developer can name them, here as a Python dictionary:

```python
stats_schema = {
    "type": "object",
    "properties": {
        "strength": {"type": "string"},
        "agility": {"type": "string"},
    },
    "required": ["strength", "agility"],
    "additionalProperties": False,
}
```

Homebrew games are different, because their stat names aren't known ahead of time. For unknown keys, an array is the right shape, for example one where every item holds a stat name and its value.